**AKS node pool and egress requirements for Managed Agents sandboxes**

Sandboxes for self-hosted Claude Managed Agents run on Azure Kubernetes Service (AKS) in a Pod Sandboxing node pool that has the taint `cma.anthropic.com/sandbox-node=true:NoSchedule` and the label `cma.anthropic.com/sandbox-node=true`. Restricting their network with the `closed` or `gateway` egress mode takes three things: the `cilium` engine, the LocalDNS node proxy disabled, and additional setup described in the release archive's documentation. A cluster using `calico` or `azure` keeps `publicInternet`. Whichever engine is present, its name goes in `aks.networkPolicy`:

```yaml
aks:
  networkPolicy: calico
egress:
  mode: publicInternet
```